Priya is a backend developer at a logistics company, and her team has decided to use Claude through Amazon Bedrock. Before writing any code, she wants reference material for that setup. So far she has been collecting notes from coworkers' chat messages and half-remembered conversations, and she is unsure which document she should be reading.

The document she needs is the Claude in Amazon Bedrock user guide. A Claude Help Center article dated March 16, 2026, titled "Where do I find Claude in Amazon Bedrock documentation?", answers that question by sending readers to this user guide. The article sits in the Help Center's Amazon Bedrock collection and links to the guide. Priya can open that collection, select the article, and follow its link to the Claude in Amazon Bedrock user guide, then share the guide with her team in place of the scattered notes.